**Q: Where does the litigation-legal oc-status skill get what it knows about each case before drafting?**

It reads four files under `~/.claude/plugins/config/claude-for-legal/litigation-legal/`, the config folder for this plugin from Anthropic's anthropics/claude-for-legal repository:

- `matters/_log.yaml` is the portfolio log, used to filter matters and supply fields.
- `matters/[slug]/matter.md` gives the matter's current posture and open questions.
- `matters/[slug]/history.md` lists recent events, which inform what the email asks outside counsel about.
- `CLAUDE.md` holds the outside counsel directive style, the signer's name and email, and the budget posture.

Here `[slug]` is the identifier of an individual matter. For each matter in scope, the skill has Claude read `matter.md` and `history.md` before it drafts that matter's status-request email.